A repository's past bugs can serve as a test for Claude Code's `/code-review` skill, and the results can guide changes to `REVIEW.md`. The bundled skill that runs this test and does the tuning is `/eval-builder`, which takes an optional question. Testing a custom classifier for Claude Approvals is its other job. You need to be signed in with a Claude subscription, be on v2.1.346 or later, and have feature-flag fetching in place.